**Message threads exclude batches and token counts**

Message threads (Claude Messages API beta, header `message-threads-2026-08-12`) add a `thread` field to `POST /v1/messages` so that the server keeps the earlier turns. Two neighbouring features don't work with them: Message Batches and token counting. The size of a threaded conversation can still be measured. Take your own copy of the entire conversation, add the `system` and `tools` that the thread uses, and run token counting on that. Continue requests leave out `system`, `tools` and the older messages, so their bodies aren't a usable input for the count.